**Questions and answers: Claude Code around the 1.0 release**

*Which version of Claude Code was the first to be generally available?*
Version 1.0.0. Its changelog entry has two items: "Claude Code is now generally available" and "Introducing Sonnet 4 and Opus 4 models".

*Could subscribers use Claude Code before that?*
Claude Max subscribers could. Version 0.2.96 made Claude Code usable with a Claude Max subscription, and it pointed to https://claude.ai/upgrade.

*When did Claude Pro follow?*
Support for a Claude Pro subscription arrived in version 1.0.11, after general availability.

*What is `/upgrade` for?*
It is a slash command added in 1.0.11 for smoother switching to Claude Max plans.

*Was streaming output from print mode a 1.0 feature?*
No, it is older. Print mode is the non-interactive mode started with `-p`, and version 0.2.66 gave it streaming output through this option:

```bash
--output-format=stream-json
```

*What did the 1.0 series add to print mode output?*
Version 1.0.17 began emitting messages from sub-tasks in `-p` mode. To find them, look for the `parent_tool_use_id` property.

*In what order did these changes land?*
Streaming output came in 0.2.66, Max support in 0.2.96, general availability with Sonnet 4 and Opus 4 in 1.0.0, Pro support with `/upgrade` in 1.0.11, and sub-task messages in 1.0.17.